The Statement Auditor managed agent, from Anthropic's anthropics/financial-services repository, only recommends pass or hold for the LP (limited partner) statements that it audits. It does not distribute them. Its README states this limit under the label "Not guaranteed", in these words: "this agent recommends pass/hold; IR distributes after human sign-off." Distribution therefore belongs to IR (investor relations) and follows a person's approval.